# Log and error reference for Claude Code self-hosted runners

A runner is the process that executes Claude Code cloud sessions inside your network as part of a self-hosted environment, which is in public beta on Team and Enterprise plans. This reference maps several messages to their meaning.

| Message | Meaning | Response |
|---|---|---|
| `access denied by the git proxy` | On a runner started with `--use-anthropic-git-proxy`, a sign to look for when sessions fail to start | Investigate the git proxy |
| A git error naming an `api.anthropic.com` address containing `/git_proxy/` | The second sign of the same problem | Investigate the git proxy |
| `Poll failed` with `rejecting the malformed poll response` | The work-poll body wasn't the JSON the queue should return, for example a page from a captive portal or intercepting proxy | If a proxy is in the path, make it leave `api.anthropic.com` responses unaltered |
| `could not read context source` | The git host kept returning HTTP `429`, or a wrapper installed as `git` kept exiting `75`, and the repository was skipped | Start a new session; the runner also retries whenever this session starts on a runner |
| `502 Bad Gateway` behind an authenticating egress proxy | The `--proxy-authorization-command` or `--proxy-authorization-file` source failed, timed out after 30 seconds, or was empty | Read the reason the runner logged |

Two cautions apply when reading these. `could not read context source` differs by one word from `could not access context source`, which reports a refused access check. The `read` skip covers a read-only repository on a runner with no `checkout` hook, unless it is the session's first repository; before v2.1.311 the start failed.

For the `502`, the log won't show everything: the command's stderr is redacted and the header value is never written.